Kenji runs infrastructure for a meal delivery startup. Claude currently requests tokens with read permissions only, and he wants to add another permission, but he can't find any field in the console that edits the requested scopes.

For a Claude Tag authorization server connection, three values are set only when connecting: **Resource** (the API the token is scoped to), **Scope** (the space-separated scopes requested) and **Allowed API paths**. Changing any of them means removing the server and connecting it again. The console doesn't show these three values, so Kenji takes them from his own records first.

He also has to watch for a gap afterward. The new connection has no **Methods** or **Path prefixes** limits until they are set again, so he notes the current ones from the **Edit connection** dialog before removal and re-enters them there once the server is reconnected.